After sweeping model, effort and thinking together on an eval for a Claude API workload, a measured latency search has numbers for many combinations of the three, each called a configuration. All of them appear in the final report as a plot or a table beneath the results, while the row-per-lever options table serves as the record of what was tried. The overall structure is the one that latency-optimization reports normally follow, the "What to hand back" skeleton.